**Our share button gets out of sync whenever the host steps in. Which Zoom Video SDK for Web events tell me that my share was cut off or that the rules changed?**

Listen for two events. `passively-stop-share` fires when you, the local user, are forced to stop sharing, and its payload is a value of the `PassiveStopShareReason` enum. `share-privilege-change` fires when the host changes share settings, and its payload is `{ privilege }`.

```javascript
client.on('passively-stop-share', (payload) => {
  console.log('Forced to stop sharing. Reason:', payload);
});

client.on('share-privilege-change', (payload) => {
  console.log('Share privilege:', payload.privilege);
});
```

The partner-built Zoom plugin's screen-share guide warns that the host may force you to stop sharing, and its examples set their `isSharing` flag to false in the `passively-stop-share` handler.